A tech lead notices that his few veterans are the only people trusted with hard problems, while newer hires wait for tasks small enough to handle. He wonders whether an AI coding tool changes who can do what. Anthropic's Matillion case study described a "multiplier effect" after most developers at the data integration company adopted Claude Code. Junior developers handled tasks that would previously have gone to seniors. Senior developers in turn tackled work that only veteran technical leads could manage before. The case study tied this effect to the adoption of Claude Code by eighty percent of Matillion's developers, who reported in internal surveys an average 41% reduction in time spent on pull requests.